To be thorough, a DevOps contractor named Ben collects every query parameter name he sees in his client's traffic and pastes them all into the masking list, including `alt` and `UPLOADTYPE`. After the restart, the proxy won't run.

Four names are off limits in `SELF_HOSTED_AGENT_PROXY_REDACT_QUERY_KEYS`, the self-hosted Agent Proxy setting that shows Anthropic's check `redacted-by-agent-proxy` in place of listed query values. The proxy refuses to start if the list includes `x-id`, `uploadType`, `alt`, or `predefinedAcl`. The refusal applies in any letter case, so `UPLOADTYPE` fails exactly as `uploadType` does.

Ben deletes those entries from the variable in the proxy's systemd service file or pod spec, leaves the names that carry secrets, and restarts:

```sh
SELF_HOSTED_AGENT_PROXY_REDACT_QUERY_KEYS=api_key,api-key
```

Checking each name before listing it avoids this failure at start.